An IT administrator at a logistics firm on a Team plan gets a ticket from the mobile group: they want Claude to try out their driver app on their Macs from a project, and they ask what has to be in place first.

Testing an iOS app from Projects in Claude Code Desktop has two extra conditions. Each Mac needs Claude Desktop v19.28495.0 or later, and on Team and Enterprise plans, Remote Control, which lets Claude work on the Mac rather than in the cloud, must be on for the organization.

These come on top of the usual requirements of the iOS Simulator pane: macOS 15 or later and Xcode with the iOS platform installed. The pane is in public beta on Pro, Max, Ultra, Team, and Enterprise plans, but not for Enterprise organizations with a HIPAA configuration enabled or with a third-party provider.